**Our developers keep asking to lift the download caps for remote sessions in Claude Desktop. Any downside to allowing everything?**

It depends on how else the device can reach the host. With `remoteFileDownloads` set to `all` (Claude Desktop 5.1231.0 or later), users can download files of any size from an SSH host or a WSL Code session, in any type that Claude Desktop doesn't refuse.

The risk is on devices where Claude Desktop is the only program able to reach the host. There, `all` hands users a route for copying files off the host in bulk. For those devices, choose `limited` and set it somewhere users can't change it, such as a machine-scoped profile or policy.